**Is updating one cluster enough, and which `ca.crt` checks the result?**

One cluster is enough only if it's the tunnel's sole install. A Claude Enterprise MCP tunnel that uses your own server certificate needs that certificate renewed from the new certificate authority (CA) wherever the tunnel is installed. As for the check, you now have two files called `ca.crt`, so pick the one in the new directory, which holds the new CA's certificate. The step is titled "Deploy a certificate from the new CA" and follows adding that CA with an Owner.